Anthropic's approach to data privacy and security draws on two inputs that the company assesses together. The first is privacy laws and regulations worldwide, and the second is the needs of Anthropic's customers. The legal scope is global: when Anthropic describes its approach to GDPR or related issues, it refers to worldwide privacy laws and regulations rather than to GDPR alone.